An employee at a design agency left a laptop on a train, still logged in to Claude. Amara, the IT administrator, wants her C# helpdesk tool to have one button that ends that person's logins on every device.

The Anthropic C# SDK has what she needs from version 13.6.0 (2026-11-05), which added support for signing organization members out everywhere. If her tool references an earlier release of the `Anthropic` package, the first step is to upgrade it to 13.6.0 or later.

That release also added two groups of error codes: one code for ramp limit errors, and codes for External Key validation failures. Code that already reads `ErrorCode` on `AnthropicServiceException`, a property introduced in 13.5.0 (2026-11-04), can be extended to treat those failures separately.